Patent agents and IP lawyers who adopt Anthropic's Claude for Legal have `/ip-legal:clearance` as their suggested first command, supplied by the `ip-legal` plugin. Someone working as product counsel starts from `/product-legal:is-this-a-problem` after installing `product-legal`. For HR counsel and employment lawyers, the first command listed is `/employment-legal:wage-hour-qa`, and the plugin to install for it is `employment-legal`.